CLAUDE.md files document repository conventions, environment setup and project-specific behaviors for teams working with Claude Code, Anthropic's agentic coding tool. Anthropic's article "How to scale agentic coding across your engineering organization" says their value grows when they are shared systematically across teams. One way it suggests doing so is to check a CLAUDE.md file into the repository root, so everyone on the project inherits the same configuration and context automatically.